**Q: My shop carries a lot of items. Which ones should I expect the growth-pulse skill to call out by name?**

For its product performance view, the growth-pulse skill in Anthropic's small-business plugin gives Claude two instructions under the heading "Top and bottom." The first is to always name the top 3 and the bottom 3 products by revenue. The second is to flag any product whose revenue moved more than 25% in either direction, so a sharp rise qualifies as much as a sharp fall. A product up 30% would be flagged even if it ranked in neither group of three. These rules appear in the skill's thresholds file, whose cutoffs are small-business defaults to be tuned to the owner's actual targets.